The state of a newly created cron-scheduled deployment in Claude Managed Agents (beta) can be read straight from the create response. There, `status` has a value such as `"active"`, `paused_reason` can be `null`, and the nested `schedule` carries `last_run_at` (also `null` in a sample creation response) and `upcoming_runs_at`. This response is the deployment object, recognizable by an ID that begins with `depl_`, as in `depl_01xyz`.